**Q: My understanding is that the report-builder skill in Anthropic's Small Business plugin asks for sign-off on the report setup just once, even if I change something. Correct?**

A: Correct. Once Claude has resolved your description into a spec (the metrics, grouping, comparison, period, and cadence), the skill has it show that spec back in a compact block and ask for one confirmation before building. It is told not to walk you through the spec field by field, because an owner who described the report in one sentence expects one answer.

If you correct something at that point, the skill has Claude apply the correction and proceed. It explicitly says not to re-confirm a second time.